A front-end developer is adding voice notes to a field inspection app. He plans to record from the browser microphone and upload short pieces one after another, each transcribed on its own by Zoom Scribe.

His draft uses one long recording session:

```js
MediaRecorder.start(timeslice)
```

The partner-built Zoom plugin in anthropics/knowledge-work-plugins advises against relying on this for standalone chunk uploads. Its Scribe troubleshooting guide, "Common Drift and Breaks", says later timeslice blobs can be partial WebM/Opus clusters without fresh container headers, the likely cause when chunk 2 onward returns empty or much weaker text. The preferred fix is to rotate the recorder per chunk:

1. Start the recorder.
2. Record one chunk window.
3. Stop the recorder.
4. Upload that blob.
5. Start a new recorder for the next chunk.

He rewrites the recording loop around these five steps.